**Q: I've got a really big call coming up, and the background is scattered everywhere: some in email, some in Slack, some in notes from earlier meetings. Can any Claude product help me pull it together?**

Claude Cowork fits this need. It can help you prepare for a major call by pulling context from four places: your calendar, Slack, your email and your past meeting notes. That covers the sources you listed and adds your calendar. Call preparation of this kind is multi-step work, and Cowork lets you delegate complete multi-step work to Claude. If you want to provide input on the preparation, you can work alongside Claude. Claude Academy has a 4-minute video that shows this scenario, titled "Delegating and scheduling tasks in Claude Cowork."